**Q: We expect to keep adding routes to our MCP tunnel in Claude Enterprise, and we issue the server certificate in-house. Is there a way to name the hosts once and not maintain a growing list?**

Yes, use the wildcard form. The Subject Alternative Name (SAN), the certificate field that lists the names a certificate is valid for, can be filled in two ways. One is a single wildcard entry, `*.<your-tunnel-domain>`, which covers all routes on the tunnel. The other is a separate DNS name for the hostname of each route. Both satisfy the requirement, but with the second one every route's hostname has to be listed. This SAN rule applies only when you are the one issuing the server certificate.